Not every match for `httpx`, `parse` or `temperature` calls for a change when a project moves to `anthropic` Python SDK 1.x from 0.x. A module may use `httpx` to call a different service. A `parse` match may come from `urllib.parse` or from pydantic's `.parse_obj`. A `temperature` variable may hold a thermostat reading rather than a sampling setting for the Claude API. Each of these is classified as an unrelated use of the same name and stays unchanged.